Tomás, a backend developer, is halfway through a refactoring session on his laptop when IT announces that coding work is moving to remote servers this afternoon. He also has a routine that runs on the laptop, and he wonders what happens to both.

IT is about to set `disableDesktopLocalSessions`, the managed key in Claude Desktop on 3P (third-party), available since version 2.42304.0, that turns off sessions of Code, the app's coding surface, that run on the device. A local session that is already running ends at its next message or later, and it cannot be resumed. Code routines set to run on the device are held while the key is set.

Tomás should finish or wrap up the refactoring before the change lands, then continue in a remote environment such as SSH. His routine stays on hold for as long as the key remains set.